**Q: I pointed my Claude scheduled task at a folder and it didn't run overnight with my laptop asleep. I thought these all ran in the cloud?**

Not once a folder is involved. Choosing a folder for a scheduled task switches on **Require this computer**, and a task with that setting runs only while your computer is awake and Claude Desktop is open. A sleeping laptop or a closed app is enough to keep it from running, so leave both up at the scheduled time.

If Claude Desktop doesn't offer the option at all, ask an admin to turn on **Computer access**.